**Q: I read that the Agent SDK masks secrets for `canUseTool` now. So I can show or log whatever the callback receives, right?**

Not everything. Version 0.3.326 of the Claude Agent SDK for TypeScript improved how secrets are masked in one value only: the `description` passed to `canUseTool`, the callback that answers permission requests for tool calls. The release left `input` itself unchanged. The improved masking therefore tells you nothing about `input`, and a secret hidden in `description` may still be readable there. If your permission prompt or log prints the call, keep the two apart. The `description` is the value that received the better masking in 0.3.326, and `input` needs the same handling that you gave it before the upgrade.